Claude for Manufacturing's `time-config.md` file suggests three kinds of shared event for the offset self-check, the onboarding step that compares one event's timestamps in two systems. One is a production work order with a completion timestamp in both the ERP and the MES export. Another is a downtime event that appears in the maintenance record and in the historian window. The third is a shipment found in the ERP and in the planning export.